Sofia, a newly promoted engineering manager, typed "help me get ready for next week" into Claude Cowork and wasn't sure what else to say. She wanted background on each meeting, an agenda, and a sense of where to spend her limited prep time.

The week-ahead prompt for Claude Cowork asks for all of that at once. With her tools connected and a Week-of folder set as the working folder, she pastes:

```
Look at my calendar for next week. For each meeting, pull the context: the last time we met, related Slack threads, attached or mentioned docs, and open items I owe them. Draft a one-paragraph agenda for each and flag the three I most need to prep for. Write it all to a single week-ahead doc for Sunday night.
```

It works with or without the Productivity plugin.